**Does the LSEG plugin for Claude handle CTD and implied repo? I believe there's a basis workflow for it.**

It does. The workflow is called Bond Futures Basis, and it sits in the Fixed Income & Rates group of the LSEG plugin for Claude. It identifies the cheapest-to-deliver (CTD), then computes both gross basis and net basis. On financing, it compares implied repo to market repo. The workflow also assesses basis trade opportunities. Like the rest of the plugin, it is designed for professionals who hold active LSEG data entitlements.